**Case study: Claude Managed Agents in an EFS workspace on Claude Platform on AWS**

A logistics company uses Claude Platform on AWS and runs Claude Managed Agents sessions in one workspace. It is considering turning off Anthropic Human Review there, which is the review by a small Anthropic team of what automated safety monitoring finds.

**The available route.** On Claude Platform on AWS, as on Claude Models on Google Cloud (Anthropic managed), there is one way to turn Anthropic Human Review off: use Enterprise Frontier Safeguards (EFS). An EFS workspace always has Anthropic Human Review off, and the company's own staff would receive a Safety Case to review instead of Anthropic's team.

**The effect on sessions.** With review off, the Claude Managed Agents service runs sessions only when three conditions are met together:

1. Claude Platform is used directly, not through a cloud provider.
2. EFS serves the organization itself and is not being offered to its customers.
3. No user profile is attached to the workspace.

The company fails the first condition, so the other two cannot help it. Both new and existing sessions are at risk.

**What the application would see.** Creating a session or sending a message to one usually comes back as a 400 error with the code `workspace_human_review_disabled`. Some workspaces accept the request, and the failure arrives later, when the session runs.

**The effect on dreams.** Claude Managed Agents dreams stop regardless of platform, because they run in no workspace where Anthropic Human Review is off.

**Outcome.** The company keeps its agents in a workspace with Anthropic Human Review on, which avoids these limits.